November 20, 2026 is the date when Enterprise organizations get Claude Data, Claude's feature for building dashboards from company data, turned on by default. The exception is an organization whose owner has already saved a setting. The two betas, certified queries (queries a data team has approved) and live sharing (results served from one person's connections), default to off for Enterprise. Team plans differ: Claude Data and both betas all start on.